Half the engineers at a fitness-class booking startup use Windows laptops, and the rest use Macs with Apple silicon. One of them has to create an environment on the company's own agent server and obtain the key that its workers will use.

Self-hosted Claude Managed Agents has a tool for this: the admin CLI, `cma-server-admin`. It creates environments and their environment keys. An environment key is held by the workers that poll the server, and it authenticates one environment's work queue and that environment's sessions.

The choice of machine matters. `cma-server-admin` runs on Linux (x86-64 and Arm) and on macOS with Apple silicon. The Macs qualify, as would a Linux host of either architecture, while Windows is not among the supported platforms. The admin CLI authenticates its requests to the server with the server API key, which setup generates.